Archiving and dismissing are the two irreversible session actions that can come up while an administrator handles a risk detection flag in Claude Managed Agents. Archiving is one way to deal with an existing session after a fix; it has no undo, and the session can lose its files. Dismissing is for a flag raised by mistake, and it likewise can't be taken back.